**Entra Workload Identity on AKS: what the pod does at runtime**

Entra Workload Identity links a Kubernetes service account on Azure Kubernetes Service (AKS) to a user-assigned managed identity. A pod that uses it reaches the Claude API in two hops. For the first, it reads the Kubernetes-projected token from the file named by `AZURE_FEDERATED_TOKEN_FILE` and submits it to Microsoft Entra's token endpoint as a federated `client_credentials` assertion. For the second, the Entra access token returned by that request is traded at Anthropic's `POST /v1/oauth/token` for a short-lived Anthropic access token, which the pod uses to call Claude.